**Q: Dynamic workflows are an opt-in setting on the agent, so I'd guess they carry their own HIPAA status, separate from the rest of Managed Agents. Right?**

No, they share the status of the product. Claude Managed Agents is not eligible for HIPAA, and this applies to all Managed Agents sub-features. Dynamic workflows, the beta feature that lets an agent write programs that run many agents and start workflow runs, are one of those sub-features, so they are not eligible for HIPAA either. It's true that you turn the feature on or off with the `workflows` setting in the agent's `multiagent` block, but having a setting doesn't give it a separate status. No HIPAA exception is listed.